In an ICD-10-PCS inpatient procedure code, the body system character is usually the second one: "D" marks Gastrointestinal and "0" marks the Central Nervous System. Someone who wants the procedure codes for one anatomical system can have Claude retrieve them by that character. The ICD-10 connector does this with the `get_by_body_system` tool.